An integration that needs real-time updates about a Zoom meeting can receive them as webhook events, sent when a meeting starts or ends, when a participant joins or leaves, and when a screen share begins or ends. The names for these six moments are `meeting.started`, `meeting.ended`, `meeting.participant_joined`, `meeting.participant_left`, `meeting.sharing_started` and `meeting.sharing_ended`. That list of six appears in "Meeting Details with Event Subscription", a use-case guide in the partner-built Zoom plugin in the GitHub repository anthropics/knowledge-work-plugins.